**Exercise: one shared settings object for two advisor integrations**

*Problem.* A team has two products. One calls the Claude API with the advisor tool (beta `advisor-tool-2026-03-01`), which lets the request's model consult another model. The other runs on Claude Managed Agents (CMA). An engineer proposes a single admin screen with four fields (`model`, `max_uses`, `max_tokens`, `caching`) and a single log reader that collects `advisor_tool_result` blocks. What needs to change?

*Step 1: where the settings go.* The API product places the advisor in `tools`. The CMA product has no advisor tool definition and uses this fragment of the agent's configuration:

```
"multiagent": {"advisor": {"type": "enabled", "model": ...}}
```

*Step 2: which fields apply.* Of the four, only `model` has a place in CMA. The options `max_uses`, `max_tokens` and `caching` do not exist for a CMA advisor, so the screen should hide them for that product.

*Step 3: when saved changes take effect.* For the API product, a new `model` or `caching` value, or switching the advisor off, edits `tools` and invalidates the thinking blocks in running conversations. On Claude Opus 5.6, Claude Sonnet 5.6, Claude Fable 5.2 and Claude Mythos 5.2 the result is a 400 for every account, unless `thinking.block_binding.prefix_mismatch_behavior` is `"drop_block"` (beta `thinking-binding-controls-2026-08-01`) on that request and all later ones. Saved changes should therefore reach new conversations only.

*Step 4: the log reader.* It works for the API product alone. CMA needs a second reader, because its advice shows up as thread events on the session's event stream.